**What happens to a conversation's data if Anthropic's safety systems flag it? Does having ZDR or HIPAA readiness override that?**

Neither arrangement overrides it. When Anthropic's automated trust and safety systems flag a chat or session on the Claude API, Anthropic may retain its inputs and outputs for up to 2 years. This holds even for organizations with zero data retention (ZDR) or HIPAA readiness in place.

A second exception works the same way: Anthropic may retain data where the law requires it, regardless of arrangement. ZDR's own definition reflects both cases. It prevents prompts and responses from being stored at rest after the API response is returned, except where needed to comply with law or combat misuse.